**I set `system` to `null` on my follow-up request to be tidy, and the 400 that came back had no error code. Is that a bug?**

It's expected. With message threads (Messages API beta, header `message-threads-2026-08-12`), a continue request must leave `system` and `tools` out entirely. Sending either one, even as `null`, is a 400. That 400 is among the thread errors that carry no `error_code`, and so is a continue request that lacks `previous_message_id`. Remove the key, and check that `thread` looks like this:

```json
"thread": {"type": "continue", "previous_message_id": "<previous response id>"}
```

In your error handling, treat `error_code` as optional on a thread 400, because a handler that assumes it is always present will miss these cases.